`too_many_connectors` is the one error code specific to List Connectors (`GET /v1/organizations/connectors`), the Claude API endpoint that lists the remote MCP servers an organization has added for its members. It comes with HTTP status 400, and retrying the request will not help. The endpoint belongs to the Connectors API, which is in beta and available to Claude Enterprise organizations only. Claude Platform (Claude Console) organizations and organizations with HIPAA readiness enabled cannot use it.